Claude Fable 5.2 tops the current lineup's prices at $8 input and $40 output per million tokens. Claude Opus 5.6 follows at $4 / $20, then Claude Sonnet 5.6 at $2 / $10, and Claude Haiku 5.5 starts from $0.10 / $0.50. All four offer a 1M-token context window and 128K max output on the synchronous Messages API. Each uses adaptive thinking, which is always on for Fable 5.2, Opus 5.6 and Sonnet 5.6 but not listed that way for Haiku 5.5.